**Scheduled agent runs in Claude Managed Agents: GA or beta? Which header, which platforms?**

Beta. Scheduled deployments, which let an agent start sessions by itself on a cron schedule, belong to Claude Managed Agents and use the beta header `managed-agents-2026-04-01`. Three platforms offer them, each with beta status: the Claude API, Claude Platform on AWS, and Claude Models on Google Cloud (Anthropic managed). None of the three has the feature at general availability. In the Python SDK the call sits under the beta namespace, as `client.beta.deployments.create`.